**`methods` on an allow entry, and what gets past it in Claude Tag**

`methods`, listed in an allow entry that names a host, is the way to let only some HTTP methods through to that host in Claude Tag. An allow entry is a Bundle's domain entry that permits matching requests.

```json
{
  "match": {"hosts": ["example.com"], "methods": ["GET", "POST"]},
  "action": {"type": "allow"}
}
```

The limit has an exception: other methods still go through if a credential or another allow entry matches them. Such entries are added with the Claude Tag API, which is in beta for Claude Enterprise organizations.